**EFS opt-in finished on our Google-managed Claude project. That's the last requirement for the Cyber Verification Program, as I understand it?**

One more condition applies. On Claude Models on Google Cloud (Google managed), opting the project in to Enterprise Frontier Safeguards (EFS, in beta) is not enough, because the Cyber Verification Program must also be on for that project. EFS doesn't enroll you in the program, so apply for it separately if you haven't. With the program on, access goes to the requests that EFS covers, and it begins once encrypted copies of their prompts and responses go to your organization's buckets. In short, you need the buckets set up, the project opted in, the program on, and encrypted copies going to the buckets.